**Q: We want to pull one person's camera feed with Zoom RTMS, but people turn video on and off all the time. How do we know who's available right now?**

In single-individual-video mode, the signaling socket tells you. The RTMS lifecycle guide in the partner-built Zoom plugin (anthropics/knowledge-work-plugins) describes two events: `event_type` 8 is PARTICIPANT_VIDEO_ON and `event_type` 9 is PARTICIPANT_VIDEO_OFF. Each has a `participants` list with `user_id` values. The guide keeps a Set of active IDs and treats these events as the control-plane signal for which participant video streams can currently be subscribed to.

```javascript
const activeVideoUsers = new Set();

function handleEventUpdate(msg) {
  const eventType = msg.event?.event_type;
  const participants = msg.event?.participants || [];

  if (eventType === 8) { // PARTICIPANT_VIDEO_ON
    for (const participant of participants) activeVideoUsers.add(participant.user_id);
  }

  if (eventType === 9) { // PARTICIPANT_VIDEO_OFF
    for (const participant of participants) activeVideoUsers.delete(participant.user_id);
  }
}
```